**I can't tell which part of my Agent Battle setup is broken and the clock is running. Is there one thing that resets it all?**

There is. For cases of doubt, the `cwc-fix` command in anthropics/cwc-workshops names this line "the universal fix":

```bash
./setup.sh --restart && rm -f .agent_cache.json
```

It takes about 30 seconds and produces a fresh world, a fresh bot, a fresh relay registration and a fresh agent. When it finishes, the participant starts the agent again with `python3 my_agent.py`.